**Q: In anthropics/commerce-agents, I assume the model writes the product title and price into the card it shows the shopper. Correct?**

No. In the presentation contract of the commerce-agents reference repository, a UI component is a tool, and the arguments the model passes carry only its judgment: which ids to show, in what order, the reason or note for each, and what to compare on. The facts come from the server. It joins every title, price, image, metric value and change record from records that tools returned earlier in the same session. The result is that the frontend never renders a model-authored value. The model picks the product, and the price on the card comes from a record that a tool returned.